A pair-programming tool lets developers interject while Claude Sonnet 5.5 edits files. To keep spending visible to the model, its author appends "tokens remaining" after every tool result. Occasionally the model ignores an interjection and says a tool result held text posing as the user.

The home-made countdown can cause this. Claude Sonnet 5.5 is trained to resist prompt injection through tool results, and text arriving right after them can make it misread real user messages. In interactive sessions where users can type mid-turn, don't add a token or budget countdown of your own after tool results.

Task budgets, a beta feature on Claude Platform, add a similar countdown and haven't been seen to cause this misread. Should the misread appear while a task budget is set, try running the session without one.